**"Succeeded" does not guarantee a complete answer in a Claude batch**

Printing the text of every succeeded result from Claude's Message Batches API can let refused or cut-off messages pass as finished work. A second `match` inside the success arm prevents this in the Anthropic Rust SDK: it takes the text for one stop reason and reports all the others. The field it inspects is `stop_reason`, and the value that leads to `text()` is `Some(StopReason::EndTurn)`.

```rust
MessageBatchResult::Succeeded(result) => match &result.message.stop_reason {
    Some(StopReason::EndTurn) => println!("{}", result.message.text()),
    other => eprintln!("Stopped: {other:?}"), // such as refused or cut off
},
```